Besides its meeting, webinar and Zoom Rooms paths, the Dashboards tag of the Zoom Accounts API includes these `GET` endpoints, as listed in the Accounts reference of the Zoom plugin for Claude:

```
/metrics/chat                          chat metrics
/metrics/client/feedback               list Zoom meetings client feedback
/metrics/client/feedback/{feedbackId}  get Zoom meetings client feedback
/metrics/client/satisfaction           client meeting satisfaction
/metrics/client_versions               client versions
/metrics/crc                           CRC port usage
/metrics/quality                       meeting quality scores
```